AI Fluency for Scientists (beta), a Claude Academy course, is written for working scientists in the life sciences, whether their work is bench, computational or clinical. It assumes no prior AI experience. Individual lessons run from 2 to 7 minutes each, and the majority are hands-on exercises that the learner carries out in Claude.